Deciding whether verifiable Access Transparency records suit an organization's obligations is the job of the Claude Platform customer. Anthropic offers the signed, append-only record of these events as information only, and did not design or certify it to meet a security, privacy, or regulatory requirement of any kind. These terms apply to the transparency log, which is in beta and is accessed through the Compliance API.